**Q: If my MCP server loses track of a task, I figured I'd set it to `unknown` and update it once I find out what happened. Does that work?**

It doesn't, because `unknown` is final. Model Context Protocol proposal SEP-1686 (Tasks, created 2025-10-20) defines four terminal task statuses: `completed`, `failed`, `cancelled` and `unknown`. A task in any of them MUST NOT transition to another status. The `unknown` status is a fallback for unexpected error conditions, not a temporary placeholder, and receivers (the parties executing the request) SHOULD use `failed` with an error message instead when possible. SEP-1686 is preserved as a historical record of the experimental tasks feature in the `2025-11-25` specification, so check the current MCP specification before implementing this.